Per-task spending on a cached Opus claims agent stepped down from roughly $0.15 to $0.137 to $0.121, and no trial dropped below 10 of 10 eval claims along the way. These numbers come from the saved run of "Cost Optimization on the Claude API," a Claude Cookbook guide published August 9, 2026, where prompt caching stayed on throughout. The three prices correspond to high, medium and low values of the effort setting, passed in the Python SDK like this:

```python
output_config={"effort": "medium"}
```